Priya runs a two-person bookkeeping practice. She wants her email assistant to greet her at a fixed hour each day, whether or not any mail has arrived. Her developer first tried reacting to incoming messages, but a quiet morning produced nothing.

The email-agent demo in the anthropics/claude-agent-sdk-demos repository has an event type for this. A listener in that demo is a TypeScript file that exports a `config` and an async `handler`. Setting `event: "scheduled_time"` makes it fire at specified times on a cron basis. A clock triggers it, so the handler gets no `Email` object. It receives `{ timestamp: Date, cron?: string }` and a `ListenerContext`, the object that offers `notify` and the email actions.

```typescript
export async function handler(
  data: { timestamp: Date, cron?: string },
  context: ListenerContext
): Promise<void> {
  await context.notify(`Good morning! Daily summary for ${data.timestamp.toDateString()}`);
}
```

The `cron` field is optional, while `timestamp` is required.